**Powering off a device you started yourself**

Before opening Claude, Samuel booted a simulated iPhone 17 in Apple's Simulator app to look at his birdwatching app. Hours after Claude tested on it, the device is still on, and he wants it off now.

Claude Code Desktop doesn't automatically shut down simulators booted outside it, such as in Apple's Simulator app or in Device Hub. With the device attached to the iOS Simulator pane, Samuel can stop it right away: he clicks the device's name at the top of the pane and selects the **Shut down** item, here **Shut down iPhone 17**.

The pane is a public beta for macOS, offered on Pro, Max, Ultra, Team, and Enterprise plans. It isn't offered to Enterprise organizations with a HIPAA configuration enabled or through a third-party provider.